Diego leads application security and already uses Clover Security with some engineering teams. Claude Code has spread through the company by word of mouth, and his attempt to survey developers in chat got a dozen replies out of several hundred.

Clover Security uses the Claude Compliance API to give security teams organization-wide visibility into Claude Code usage. It shows who is building with Claude Code, how much is already protected by Clover and where the gaps are. It then extends Clover's security controls to every developer.

On Claude Enterprise, the Compliance API includes session content from Claude Code via the CLI and Claude Desktop. Diego's first step is asking the organization's Primary Owner to enable the API in Organization settings > API, which only that role can do. An access key is then created and the instance is connected to Clover.